**Q: As an admin, I still list `pluginDigests` in our Claude Code managed settings. Does that do anything, and when do plugins from our remote marketplace count as the organization's?**

`pluginDigests` does nothing now: Claude Code 2.1.325 (November 13, 2026) deprecated it and began ignoring it.

The same release changed which plugins count as the organization's. Plugins of a remote marketplace were treated that way when managed settings declare them, enable them, and list them in `prependPlugins` or `appendPlugins`. The release described those three things together, so check that your managed settings do the declaring, the enabling and the listing in one of those two keys, rather than relying on `pluginDigests`.